**A Microsoft Foundry error that names a different product**

A developer calling Claude through Microsoft Foundry may get a 400 response that mentions Azure AI Foundry and wonder whether it refers to something else. It doesn't: both names mean the same platform. The full text is ``The `fallbacks` parameter is not supported for Azure AI Foundry requests.`` and the error type is `invalid_request_error`. It appears when the request asks for a refusal to be retried on another model by the server, which is what the `fallbacks` field of the server-side fallback beta does.